`code_challenge_methods_supported` has to keep `S256` when you edit the authorization server's document to publish split metadata for an MCP tunnel in Claude Enterprise. Split metadata gives browsers one hostname and Claude a tunnel hostname, as this excerpt for a route named `auth` shows:

```json
{
  "issuer": "https://auth.abc123.tunnel.anthropic.com",
  "authorization_endpoint": "https://sso.example.corp/authorize",
  "token_endpoint": "https://auth.abc123.tunnel.anthropic.com/oauth/token",
  "registration_endpoint": "https://auth.abc123.tunnel.anthropic.com/oauth/register",
  "code_challenge_methods_supported": ["S256"]
}
```